**An 85% cost drop with no meaningful speedup**

An agent whose tasks were short, about 3.5 calls each on roughly 17,000-token prompts, went from about $0.25 to about $0.04 per task while its waits barely moved: p90 time to first token read 0.70s before and 0.69s after, and p50 time to last token read 6.1s and 6.2s, differences inside run-to-run noise. Correct answers stood at 99.0% and 98.4%, not a significant gap. The Claude Cookbook reported this on November 2, 2026, for Opus 5.5 at medium effort. The change behind it was Claude API prompt caching, which had little repeated prompt content to skip on tasks this small.